Whenever cloud credential settings change, an infrastructure administrator re-pushes device profiles to her third-party (3P) Claude Desktop fleet, although she already runs a bootstrap server that hands out configuration.

Claude Desktop v1.25927.0 (2026-08-04) made these keys deliverable by a bootstrap server:

* `disableDeepLinkRegistration`, `microsoftAuthBroker`, `userContentRendererUrl`
* `inferenceFoundryTenantId`, `inferenceFoundryClientId`
* `inferenceCredentialHelper`, with its TTL, timeout, and silent-refresh keys
* `inferenceBedrockProfile`, `inferenceBedrockAwsDir`, `inferenceBedrockAwsCliPath`
* `inferenceVertexCredentialsFile`

She can serve them from the bootstrap server. The keys that name a local executable go through a consent prompt, which asks each user once. Setting `trustBootstrapLocalExec` to `true`, only from MDM or a local configuration file, accepts them for everyone in advance; v1.26832.0 renamed that key `trustBootstrapDelivery` and kept the old name working.